# Verifying an agent identity token

A self-hosted Claude Managed Agents server can sign a short-lived JWT, the agent identity token, that tells an MCP server or gateway which agent is calling. That MCP server or gateway is called the receiver. The issuer is the `https://` URL where the server's operator publishes public keys. A receiver accepts a request only when every check below passes.

## Signature

The receiver reads `kid` from the token's header and picks the key with that ID from the key set at `<issuer>/.well-known/jwks.json`. When the Managed Agents server sets `jwks_uri`, the key set lives at that URL instead. An RSA key uses the algorithm `RS256`. The signature must verify under the selected key.

## Header and claims

| Field | Requirement |
|---|---|
| `iss` | Equals the issuer URL |
| `aud` | Equals the receiver's audience |
| `exp` | In the future |
| `iat` | Not in the future |
| `typ` (token header) | `agent+jwt` |
| `token_use` | `agent` |

## Authorization

Passing those checks shows that the token is authentic, current and addressed to this receiver. It does not show that the agent ought to have access, since the author of any agent can ask for a token for the receiver's audience. The receiver therefore also needs an access rule that allows the `agent_id` claim, which holds the agent's ID in the API. Each agent's rules should be built on that claim, and a subagent needs a rule for its own ID.

## Repeated tokens

The same `jti` value can legitimately arrive more than once. A single tool listing or tool call may take several requests, and those requests carry the same token, so the receiver should accept the repeat.